Under async tools, a Claude Managed Agents option that lets the agent proceed while tool calls are open, an approval request pauses exactly one thing: the call it belongs to. The agent itself is not held and can go on with other work while a person considers that call. This makes the option a poor fit for a human-in-the-loop design whose requirement is that all work stops until someone decides. For such a design, create the session without async tools.